**Honestly, I'm worn out. I keep a text file of instructions and paste it into Claude Code at the top of every prompt of a certain kind, and half the time I forget. Is there a better way to do this?**

Skills in Claude Code exist for this problem. You stop pasting the same guidance into each prompt and write it down a single time, as a skill, in a place that Claude Code reads automatically when a request matches. From then on the guidance is applied consistently every time, and you no longer have to remember to include it. A skill lives in a SKILL.md file. The Claude Academy course "Introduction to agent skills" walks through creating your first one.